**Planning a tool fix for Claude API conversations that are already running**

Improving a tool definition involves two decisions: what to change, and what the change does to conversations in progress.

**Choosing the change.** Calling tool A instead of tool B points to ambiguous descriptions, so rewrite them around when each tool applies as well as what it does. A tool that is never called points to a duplicate name or a too-generic schema, so check the names and add `input_examples`. For inputs that break the schema, invented parameters call for `strict: true`, wrong types call for `strict: true` or `input_examples`, and out-of-enum values call for a smaller enum or `input_examples` with valid choices. `strict: true` requires a schema in the supported subset.

**If the model has preserved thinking.** Changing the tools and then sending a thinking block back produces `The block is bound to a different conversation`. Edits to the system prompt or to a message before the block do too. Prefer appending updates to editing what was sent. If the edit has already happened, drop the invalid thinking blocks to continue.

**If the fix is a new tool and the conversation is cached.** Prepending it to the tools array midway is a likely way to break the prompt cache. Declare it from the first request with `defer_loading: true`, and tool search will load it inline.

**If you are tempted to vary request settings instead.** Varying `tool_choice`, the thinking configuration or `output_config.effort` likely turns every request into a cache miss. Hold the last two constant throughout the cached conversation. Either keep `tool_choice` stable or position the `cache_control` breakpoint ahead of the variation point.